**`prompt_id` on hook inputs**

`prompt_id` is an optional field of `BaseHookInput`, the base of every hook input type in the TypeScript Agent SDK. It holds a UUID identifying the user prompt currently being processed, and its value matches the `prompt.id` attribute on OpenTelemetry events. The field is absent until the first user input. It requires Claude Code v2.1.196 or later.

```typescript
function logPrompt(input: BaseHookInput) {
  if (input.prompt_id !== undefined) {
    console.log(input.prompt_id);
  }
}
```